# Decision Guide: Does a Request Belong to `k12-check-for-understanding`?

`k12-check-for-understanding` is a skill in Anthropic's anthropics/k12-teacher-skills repository that produces a short formative math check, called a Check for Understanding (CFU). Four questions settle whether it applies to a teacher's request.

**1. Is the subject math?** The skill covers arithmetic, fractions, ratio and proportion, geometry, algebra, functions, statistics and probability, calculus and CCSS-M codes. If the subject is ELA, science or social studies, Claude is told to set the skill aside and help as it normally would, without naming the skill. If the subject is ambiguous, Claude is to ask in Step 1.

**2. Is the teacher asking for a check?** The skill triggers on requests to create, write, generate or design a check for understanding, formative check, quick check or exit ticket for a math concept or standard. Implicit signals count too, such as "I need to see who got it before I move on." The skill's description says to load it before asking any clarifying question about grade, standard or topic.

**3. Will the result be scored?** A CFU is read for what it shows and is never graded; it is meant as a five-minute read of a class. A quiz, test, practice set or bare answer key is a different job.

**4. Is the request really about a lesson?** Three sibling skills handle lesson work:

| The teacher wants to | Skill |
|---|---|
| Create a lesson (it brings its own exit ticket) | `k12-lesson-plan-creation` |
| Tier a lesson | `k12-lesson-differentiation` |
| Prepare to teach a lesson | `k12-lesson-prep` |